**Q: What happens in the Zoom plugin's meeting architecture when Zoom's API acts up or webhooks never show up? I've been burned by both before.**

The distributed meeting architecture in the partner-built Zoom plugin (anthropics/knowledge-work-plugins) names three fallback mechanisms. First comes retry with exponential backoff plus jitter, that is, growing waits with a random offset, applied to retriable failures, which it lists as `429/5xx/network`. Second is a circuit breaker around the Zoom API dependency, a guard that stops calls for a while after repeated failures. Third is a reconciliation poller, used when webhook delivery is delayed or missed; it pulls meeting data over REST. Retries and the breaker address your API trouble, and the poller addresses the missing webhooks.